**Hiding routine sign-ins from a weekly digest**

Tomás assembles a weekly summary of changes in his company's Claude organization, but successful logins crowd out everything interesting. His script currently deletes those rows after downloading them.

In the Claude Compliance API, `GET /v1/compliance/activities` accepts `exclude_activity_types[]`, which leaves activities of the listed types out of the results. He names the noisy types and receives everything else:

```http
GET /v1/compliance/activities?exclude_activity_types[]=sso_login_succeeded&exclude_activity_types[]=user_logged_out
anthropic-version: 2023-06-01
```

The opposite filter, `activity_types[]`, returns only the types listed. The two cannot be combined in one request, so he has to pick an approach: list what to drop when most types matter, or list what to keep when only a few do. For a broad digest, excluding is the shorter list.